Who decides how much a Claude model thinks? If the developer does so manually with `budget_tokens`, the mode is extended thinking, found on earlier Claude models. If the model makes the decision while the developer steers it through the effort parameter, as on Claude Opus 4.8 and Claude Opus 5.6, the mode is called adaptive thinking.